A grant writer habitually pasted in her prompt, copied Claude's first draft, and jumped to the next application. A colleague suggested she keep going in the same chat, and she asked whether that made any measurable difference.

Anthropic's AI Fluency Index (February 2026) has a name for her colleague's habit: iteration and refinement. It means building on previous exchanges to refine one's work, as opposed to accepting Claude's first response and moving to a new task. In the Claude.ai conversations studied, those with iteration exhibited on average 2.67 additional fluency behaviors, about twice the 1.33 seen in non-iterative ones. The finding is a strong association. In practice, Anthropic suggests treating the first response as a starting point, asking follow-up questions, pushing back on parts that feel wrong, and refining the request.